**Five misconceptions about the Anthropic C# SDK for the Claude API**

**"If grep can't find `stop_reason` in the DLL, the SDK doesn't expose it."** Running `strings` over `Anthropic.dll` does not surface snake_case wire fields (the names used in the API's JSON), because they are stored differently. The values are available under PascalCase properties: `response.StopReason` for `stop_reason` and `response.Usage.OutputTokens` for `output_tokens`. Write the property and compile to confirm it.

**"Clearing tool uses and compaction share a beta flag."** Each has its own. A `client.Beta.Messages.*` request whose `ContextManagement` is a `BetaContextManagementConfig` holding a `BetaClearToolUses20250919Edit` in `Edits` needs `Betas = ["context-management-2025-06-27"]`. The flag `compact-2026-01-12` goes with `BetaCompact20260112Edit`.

**"A tool class can always be constructed empty."** Tool search is a counterexample. `ToolSearchToolRegex20251119` requires its `Type` to be set by the caller, as in `new ToolUnion(new ToolSearchToolRegex20251119 { Type = ToolSearchToolRegex20251119Type.ToolSearchToolRegex20251119 })`. The feature itself is non-beta.

**"One code execution class serves every feature."** Programmatic tool calling is built on `CodeExecutionTool20260120`, together with `ToolResultBlockParam` and `ContentBlockParam`, on the non-beta `client.Messages.*` endpoint. Agent Skills is paired with a different class, `CodeExecutionTool20260521`.

**"Anything beyond plain text needs the beta client."** Vision, citations, search results, mid-conversation system messages, and request and response headers are all handled by `client.Messages.*` using types from `Anthropic.Models.Messages`. Among the features on this page, only the two context edits use `Beta`-prefixed types from `Anthropic.Models.Beta.Messages`.